# Triage by moment: when did the CMEK problem appear?

The point at which a customer-managed encryption key (CMEK) problem shows up narrows the search. Find the moment that matches.

**While checking the key.** **Connection failed** in the Claude Console reports a failed key check. **Verify** there, **Add** on claude.ai, and the Admin API's validate call share one check, so switching between them tests nothing new. Look instead at the causes for your provider: AWS KMS, Google Cloud KMS, or Azure Key Vault.

**Minutes after granting access on Azure.** A fresh role assignment in Azure Key Vault may not have taken effect. Give it a few minutes and try once more.

**While attaching on Claude Platform on AWS.** This platform lacks a **Verify** step, which makes the attach the place where key trouble surfaces. Print the policy with `aws kms get-key-policy` and set it beside the setup page's policy to spot a mismatch. If you have ruled out the known causes and it still fails, open CloudTrail in the key's account and find the denied `kms:` event. It names the calling principal and, for cryptographic calls, includes the encryption context. Correct what it exposes and click **Save** again.

**During normal traffic, with a 503.** `cmek_key_unreachable` says that Anthropic couldn't reach the workspace's key. Resend the request. For repeated failures, check the key's availability in your key management service or contact Anthropic support.

**When one feature stops working.** CMEK turns some features off. Check the Claude Platform list or the Claude Enterprise list, whichever covers your product.

**None of the above.** Contact your Anthropic account team.